`cache_read_input_tokens` is one of four token fields in the `usage` of a Claude Managed Agents (beta) session, and it counts tokens read from the prompt cache. Next to it, `cache_creation` reports cache-creation tokens by cache lifetime, `input_tokens` covers only uncached input across all model calls, and `output_tokens` totals output across all model calls.

```json
{
  "input_tokens": 5000,
  "output_tokens": 3200,
  "cache_read_input_tokens": 20000,
  "cache_creation": {
    "ephemeral_5m_input_tokens": 2000,
    "ephemeral_1h_input_tokens": 0
  }
}
```

The 20,000 cache-read tokens here are not part of the 5,000 `input_tokens`.